An app that wants to show a mockup beside each choice in Claude's clarifying questions has to turn previews on, because the TypeScript Claude Agent SDK leaves them off by default. Until then, the options in an `AskUserQuestion` call carry a `label` and a `description` but no `preview` field, and Claude produces no mockups at all. The switch is the query option `toolConfig.askUserQuestion.previewFormat`, which accepts `"markdown"` or `"html"`.

```typescript
toolConfig: {
  askUserQuestion: { previewFormat: "markdown" }
}
```